**Q: One step in my agent fetches a massive record dump, and Claude only needs a handful of rows from it. Is there a Claude API feature for trimming that before Claude sees it?**

Programmatic tool calling (PTC) covers this case. With PTC, Claude writes a script that calls your tools and processes what they return, so the filtering happens in code before anything enters the context window. Token cost then tracks the script's final output, not the bulky intermediate data. If the script reduces the dump to five rows, those five rows are what drive the token cost.

Large results that need filtering are one of two situations PTC suits. The other is a task built from many tool calls that run one after another.